**Q: Our organization keeps stalling because we can't agree on the ideal first AI project. Has anyone in the humanitarian sector given advice on where to begin?**

Kristy Crabtree, Global Lead of Technology for Programs at the International Rescue Committee (IRC), addressed this when Anthropic asked what she would tell organizations trying to figure out where to start with AI. Her first point was that there is no perfect place to start. She recommended beginning with something that is easy to measure, or where it is easy to know whether it is working well or not. Crabtree gave this advice while discussing the IRC's pilot in Burkina Faso, where Claude was used to turn inconsistent frontline health data into offline dashboards.